The analytics page of a marketing copy generator counts how often the agent declines a request. Transcripts suggest more declines than the counter shows.

In Claude Managed Agents (beta) with async tools, where scripts make the agent's tool calls, only an idle event reports a refusal. Nothing reports it while a script is still working. If the agent reads a message first, no event reports that refusal at all.

Even an idle event can be silent about it. With no script open, the event after a refusal can have `end_turn`, and its `stop_details` then reports the refusal only if the refusal gave a category or an explanation. Java and PHP call the field `stopDetails`, and C# and Go call it `StopDetails`. The counter should inspect that field on `end_turn` events and treat its total as possibly lower than the true number.